Partway through a long trip itinerary, a travel planner's .NET worker stopped receiving text from Claude, and five minutes later the stream failed. The developer wants to know where that number comes from and whether this worker can wait indefinitely.

That cutoff is a default of the Anthropic C# SDK: a stream that has already started fails after 5 minutes with no data. The setting that governs it is `StreamIdleTimeout`, which can go on the client or inside `WithOptions`. The value `Timeout.InfiniteTimeSpan` removes the limit. This version changes it for one streaming call and leaves the shared client untouched, with `parameters` as a `MessageCreateParams`:

```csharp
using System;
using System.Threading;

var stream = client
    .WithOptions(options =>
        options with { StreamIdleTimeout = Timeout.InfiniteTimeSpan }
    )
    .Messages.CreateStreaming(parameters);

await foreach (var message in stream)
{
    Console.WriteLine(message);
}
```